**Am I supposed to rewrite my MCP App for every host? What's the long-term aim here?**

Avoiding per-host rewrites is an explicit goal. One success criterion of the MCP Apps Working Group is that MCP Apps can run unmodified across multiple major hosts. Another is broader: that MCP Apps is the standard UI layer of the agentic web.

These are criteria by which the group measures its success, so read them as aims and not as a guarantee about any particular host. Hosts still control their own user experience and visual design, while the group standardizes the interoperability and security contract. MCP Apps is the official extension for interactive user interfaces over the Model Context Protocol (MCP).